**Q: My understanding is that SEP-2260 only discourages an MCP server from pushing elicitation requests out of the blue. So it's still allowed, just frowned upon?**

That describes an option the proposal turned down. SEP-2260, the Model Context Protocol proposal created 2026-02-16, considered "soft deprecation": **SHOULD NOT** language that would discourage standalone server-initiated `roots/list`, `sampling/createMessage` and `elicitation/create` requests without prohibiting them. It rejected that and chose an outright ban, under which standalone requests of those types **MUST NOT** be implemented. Standalone here means sent with no originating client request, such as `tools/call`, `resources/read` or `prompts/get`. The server-to-client `ping` is exempt. Protocol changes after the proposal was finalized are not reflected in it, so check the current MCP specification for binding requirements.